# Design note: the path of a Claude Code request on Claude Platform on AWS

**Who serves the request.** Anthropic operates Claude Platform on AWS, and a request sent to it reaches Anthropic's API directly. AWS supplies the authentication, the IAM access control, and the billing through AWS Marketplace. A team using it gets the same models and API features as the Claude API, released on the same schedule.

**Where the request is sent.** Claude Code builds the base URL from the AWS region using this pattern:

```
https://aws-external-anthropic.{region}.api.aws
```

With the region `us-east-1`, the pattern gives `https://aws-external-anthropic.us-east-1.api.aws`. The region itself is resolved with the same precedence that Claude Code applies for Amazon Bedrock. A deployment that needs a different address sets `ANTHROPIC_AWS_BASE_URL`, which overrides the URL directly.

**How the request proves its identity.** Claude Code supports two methods. The first is AWS credentials with SigV4, where the caller authenticates as an IAM principal. The second is a workspace API key, a long-lived key generated in the AWS Console, which suits teams that don't want to manage federated AWS credentials.

**Where SigV4 credentials are found.** Claude Code signs each request using the standard AWS credential chain. That chain includes:

- environment variables
- shared credentials in `~/.aws/credentials`
- IAM roles
- AWS SSO sessions
- any other sources the AWS SDK supports

A developer with an SSO session and a machine with an IAM role therefore both authenticate through the same chain.